**My client already sends `managed-agents-2026-04-01` on everything. I added the memory beta next to it, figuring betas just stack, and now my memory store calls fail with a 400. What happened?**

These two betas don't stack. Sending `managed-agents-2026-04-01` together with `agent-memory-2026-07-22` on a memory store call returns a 400 error on the Claude API, Claude Platform on AWS, and Claude Models on Google Cloud (Anthropic managed).

The fix is to swap one header for the other. For calls to memory stores, the beta Claude Managed Agents feature that keeps agent memory across sessions, replace `managed-agents-2026-04-01` with `agent-memory-2026-07-22`. Leave your session calls alone: session endpoints, including attaching a store to a session, use `managed-agents-2026-04-01`. A client that applies one fixed header list to every request therefore needs to pick the header per endpoint.